Historical Balance Format, API type `HISTORICAL_BALANCE`, is a TRES Finance balance report that does not exist as a standalone report in the UI. TRES Finance generates it when the Asset Balances report is exported with Time Capsule enabled. Its columns are the same as those of Asset Balances, but the figures are balances reconstructed at the past date the user selected.